**Claude Code acts like my CLAUDE.md doesn't exist. What should I check first?**

Confirm that the file was loaded at all. Run this in the session:

```text
/context all
```

Under **Memory files**, look for each CLAUDE.md and CLAUDE.local.md that should load at launch. Any that are absent from the list are invisible to Claude. Next, verify that the file sits in a location that gets loaded for your session. You can use `/memory` to open and edit the files. One exception: a `CLAUDE.md` in a subdirectory of your working directory loads on demand, so it won't appear in that list.